Someone at a translation agency pastes a worker's startup config into a public forum post while asking for help, then deletes the post an hour later. The config contained the credential for the agency's self-hosted sandbox. The team's lead proposes waiting to see whether Anthropic raises an alarm.

Waiting is the wrong plan. In Claude Managed Agents (beta, header `managed-agents-2026-04-01`), a self-hosted worker uses the environment service key, `ANTHROPIC_ENVIRONMENT_KEY`, to poll the environment's work queue and to submit results back to sessions. Anthropic is able to spot anomalous usage patterns, yet it has no way of knowing that this key was compromised. Silence from Anthropic therefore doesn't show that the key is safe.

Suspicion alone is enough reason to act. The agency should revoke the key immediately and generate a replacement, keeping the new one in a secrets manager and out of environment files and sandbox images.